**Q: Hi! I'm wiring up a Zoom Phone app and need to see the opt statuses for numbers tied to SMS consent. I found campaign scopes, but which permission does the consent version want?**

SMS Consent has its own scope. The granular scopes reference in the Zoom plugin for Claude (`skills/oauth/references/granular-scopes.md` in anthropics/knowledge-work-plugins) lists the endpoint "List opt statuses of phone numbers assigned to SMS consent" with `phone:read:sms_consent_number_opt_status:admin` or `phone:read:sms_consent_number_opt_status:master`.

The name is easy to confuse with the SMS campaign scope, so check the resource segment: the consent scope says `sms_consent_number_opt_status`, while the campaign one says `sms_campaign_number_opt_status`. That listing endpoint is the only one in the reference's SMS Consent table.